The first two principles of the `documentation` skill in Anthropic's Engineering plugin each come with a brief explanation. "Write for the reader" is paired with the question "Who is reading this and what do they need?" The second, "Start with the most useful information", is explained as "Don't bury the lede".